**Were the exercises in AI Fluency for K-12 Educators ever tried out on teachers?**

They were. As part of developing the Claude Academy course AI Fluency for K-12 Educators, Teach For America piloted the exercises directly with teachers, and the purpose of those pilots was to gather concrete feedback. Teach For America is the leadership development organization that partnered with Anthropic on the course. Piloting was one of three ways it shaped the material. The other two were contributing real classroom examples and applying pedagogical expertise so that the course reflects how educators actually teach and learn.